**Where do refresh requests go?**

*Which URL renews a Linked billing customer's token, and what do I call it with? Python.*

Send a POST to `https://auth.claude.com/v1/oauth/token`, the token endpoint for Linked billing in Claude Platform OAuth (a beta service, so endpoints can change). Anthropic's Python refresh sample uses `httpx2`, an HTTP package that comes with the Anthropic SDK, and passes the request fields as JSON with an explicit timeout:

```python
import httpx2  # comes with the Anthropic SDK

TOKEN_URL = "https://auth.claude.com/v1/oauth/token"
REQUEST_TIMEOUT = httpx2.Timeout(10, connect=2)

response = httpx2.post(TOKEN_URL, json=request, timeout=REQUEST_TIMEOUT)
```

Here `request` is the dictionary holding the grant type, the refresh token and your app's client authentication. Don't put automatic retries around this call, because a late resend of a used refresh token ends the customer's link.